To have Claude told to run a particular skill just before it commits, a Claude Code user relies on the skill's name. Release 2.1.286 improved the commit guidance so that this instruction is given for commits other than those that are docs-only or tests-only. The condition is that either the project's skills or the user's skills contain one called `verify`.